**I've been reading about the Socialinsider plugin for Claude, and I assumed it just works from old reports I export and paste into the chat myself. Is that how it gets its numbers?**

No, the data comes from your Socialinsider account. The plugin's Claude marketplace listing says it pulls live data from that account, and it names three kinds: engagement, reach and follower data. Socialinsider is a social media analytics plugin covering Instagram, Facebook, TikTok, YouTube, LinkedIn and X. Once the live figures have been pulled from your account, you can have Claude use them to audit profiles, benchmark competitors and recap campaigns.